Matching the SDK worker's behavior in a hand-written worker takes more than executing tools and posting `user.custom_tool_result` events. In certain SDK versions, the prebuilt SDK worker for Claude Managed Agents (beta) self-hosted sandboxes also acts on one piece of information for every custom tool call, and your own worker should act on it as well. That piece of information is the call's permission outcome.